The `name` parameter of Update Agent (`POST /v1/agents/{agent_id}`) holds the agent's human-readable name in the Claude Managed Agents beta. It is an optional string that must be non-empty and has a maximum length of 256. Omitting it preserves the current name. It cannot be cleared, which sets it apart from `description` and `system`, where an empty string or null removes the value.